**Decision guide: can I use Claude thinking here, and will it help?**

Thinking is the work Claude does before it answers. Three checks tell you whether to rely on it.

**1. Is your model supported?** These model IDs support thinking:

| Family | Model IDs |
|---|---|
| Fable | claude-fable-5-2, claude-fable-5-1, claude-fable-5 |
| Mythos | claude-mythos-5-2, claude-mythos-5-1, claude-mythos-5, claude-mythos-preview |
| Opus | claude-opus-5-6, claude-opus-5-5, claude-opus-5, claude-opus-4-8, claude-opus-4-7, claude-opus-4-6, claude-opus-4-5-20251101 |
| Sonnet | claude-sonnet-5-6, claude-sonnet-5-5, claude-sonnet-5, claude-sonnet-4-6 |
| Haiku | claude-haiku-5-5, claude-haiku-4-5-20251001 |

**2. Is your platform supported?** Thinking is stable on each of the following:

- Claude API
- Amazon Bedrock
- Amazon Bedrock (bedrock-runtime)
- Claude Platform on AWS
- Claude Models on Google Cloud (Anthropic managed)
- Claude Models on Google Cloud (Google managed)
- Microsoft Foundry

On data retention, thinking is eligible for ZDR, with restrictions for Covered Models.

**3. Does the task depend on steps?** If you are solving math, writing code, analyzing something or running an agent, thinking gives the most benefit. If you need a quick lookup or a brief label, expect a small gain, and expect Claude to think little about the request.

A fourth case is easy to misjudge. When an answer fails because Claude doesn't have a fact, thinking is the wrong remedy, because it cannot add knowledge that Claude lacks. Debugging a function whose code is in the prompt is step-based work that suits thinking. Asking for a figure Claude was never given is a missing-fact problem, and thinking leaves it unsolved.